The visual artifact is the default output of the content-strategy skill in Anthropic's Small Business plugin (GitHub repository anthropics/knowledge-work-plugins). It renders the skill's 30-day content brief as an HTML page in the house style. What to promote is the lead. Each pick comes with the reason behind it, with its numbers set in tabular-nums, and each push carries a channel call.